Claude Sonnet 5.5 at `high` effort reached 57.2% for $1.13 USD per task in Anthropic's November 3, 2026, runs of DeepResearch Bench II, a research benchmark graded by expert-derived rubrics. On the same 44 tasks, those every setting answered and the Claude Opus 4.6 judge fully graded, Claude Opus 5.5 at `medium` reached 59.6% for $1.68 USD. Opus 5.5 led by 2.4 points, with a 95% interval of 1.0 to 3.8, and cost roughly 1.5 times as much per task.